**Adding an expand-to-fullscreen button to an MCP widget**

An expand button in an MCP app widget should appear only if the host lists `"fullscreen"` in `getHostContext().availableDisplayModes`; a mode that isn't offered means the control stays hidden. The three modes a widget can ask for are `"inline"`, `"pip"` and `"fullscreen"`. After a request, the host fires `onhostcontextchanged` carrying updated `displayMode` and `containerDimensions`, the cue to re-render at that size. The messaging reference in Anthropic's `build-mcp-app` skill makes the request with the `@modelcontextprotocol/ext-apps` method `app.requestDisplayMode`.

```js
expandBtn.onclick = () => app.requestDisplayMode({ mode: "fullscreen" });
```